**There's a setting called Ultracode on the effort slider in Claude Desktop's Code tab. Is that a separate model?**

It's a position on the effort slider rather than an entry in the model picker. Claude Desktop v1.11187.4 (2026-06-05) added Ultracode to the Code effort slider, the control that sets the effort level for a session. Choosing it did two things together: it selected the highest effort level, and it turned on dynamic workflows for that session. So Ultracode does more than set maximum effort, and the dynamic workflows it enables apply to the session in which you chose it.